# Worked example: reading a `meeting_assistant_started` record

An administrator pulls activities from the Compliance API (`GET /v1/compliance/activities`) and finds the record below, trimmed to five fields.

```json
{
  "type": "meeting_assistant_started",
  "meeting_assistant_id": "mtas_01HX...",
  "start_path": "scheduled",
  "attested_internal": false,
  "invite_audience": "verified_internal"
}
```

The `type` says that the Claude Meetings assistant was started on behalf of a member. The assistant's job is to enter the meeting as its own participant and put its notes in a Claude project. The tagged ID in `meeting_assistant_id` identifies this one run of the assistant.

Next comes `start_path`. Here it is `scheduled`, so the join came from the member's calendar. Had the member's own app sent the assistant, the value would be `session`; the third option is `unspecified`.

The last two fields seem to disagree, but they report different things. `invite_audience` describes what the calendar invitation said about who was invited, and it can be `verified_internal`, `has_external`, `unknown`, `not_checked` or `unspecified`. `attested_internal` describes a statement by the member's app that everyone in the meeting belongs to the organization, made because the member confirmed it or because the app checked the invitation. For `scheduled` starts it is always false, as it is for starts that the app sent by itself. The `false` in this record follows from the start path and is no evidence of outsiders.

Suppose the administrator now wants the meeting link. This record does not carry it. It may carry `meeting_digest`, a keyed hash of the meeting's code or ID. For a given code or ID, the hash is identical on every record of the organization that includes it, `meeting_assistant_stopped` among them, which makes it usable for matching.